**Q: Which birthdays does `/pre-meeting` watch for?**

The `/pre-meeting` skill in Anthropic's Claude for Financial Advisors plugin checks a household's key dates against five milestone triggers:

- Turning 50 is the trigger for catch-up contributions.
- Age 59½ is the trigger for penalty-free withdrawals.
- Ages 62-70 are the window for Social Security.
- Age 65 is the trigger for Medicare.
- The RMD age is the trigger for required minimum distributions.

A member who is at or approaching any of these appears in the Planning Opportunities section of the prep document.